A language-tutoring app shows learners a dead end whenever a model declines a message. The developer wants a second model to pick up those messages and needs to know what that does to the monthly bill.

Client-side fallback, a beta SDK middleware for the Claude Messages API, retries a refused request on the next model in a list that you set on the client. For budgeting, count every retry as its own request, charged at the prices of the fallback model. In this Python setup, a retry is priced as a Claude Opus 4.8 call, whichever model was asked first:

```python
from anthropic import Anthropic, BetaRefusalFallbackMiddleware

client = Anthropic(
    middleware=[BetaRefusalFallbackMiddleware([{"model": "claude-opus-4-8"}])],
)
```

The refused request is also billed in some cases, so the estimate should leave room for it. The middleware redeems fallback credit automatically, which keeps a cached conversation from being billed as a second cache write.